**Worked example: a `run_tests` tool driven by the Managed Agents session tool runner**

Suppose a Claude Managed Agents code-review agent declares a custom tool called `run_tests` with a `test_path` string input. The TypeScript SDK's beta session tool runner can execute that tool on the client whenever a call is allowed, post the result back and reconnect by itself.

First define the implementation. `betaZodTool` comes from `@anthropic-ai/sdk/helpers/beta/zod`, `z` comes from `zod/v4`, and the tool's `name` has to be the same one that the agent uses.

```typescript
import { betaZodTool } from "@anthropic-ai/sdk/helpers/beta/zod";
import { z } from "zod/v4";

const runTests = betaZodTool({
  name: "run_tests",
  description: "Run the test suite",
  inputSchema: z.object({ test_path: z.string() }),
  run: async () => "All 42 tests passed.",
});

const runner = client.beta.sessions.events.toolRunner(session.id, { tools: [runTests], maxIdleMs: 0 });
async function runTools() {
  for await (const call of runner) if (call.isError) console.error(`${call.name} failed`);
}
const stop = new AbortController();
try {
  await Promise.all([runTools(), followSession(stop.signal).finally(() => runner.abort())]);
} finally {
  stop.abort();
}
```

With `maxIdleMs: 0`, the runner has no idle timeout. It is an async iterable that yields tool calls, which is why `runTools` can log each one whose `isError` is set, and `runner.abort()` is how it is stopped.

`followSession` is your own event loop function. It sends the user message, answers paused calls and hands `stop.signal` to the requests it makes. The `.finally()` on it aborts the runner as soon as it returns, so it must keep reconnecting until the turn has ended. The outer `finally` block calls `stop.abort()` whichever way `Promise.all` settles.